**Worked example: capping spend on a Claude Managed Agents session**

A team wants each run of a research agent on Claude Managed Agents (beta) to pause at about $1.25. A session budget does this: it caps spend, measured at public list prices.

*Writing the amount.* The field `max_list_cost.amount` takes a whole number of US cents as a string. For $1.25 USD the value is `"125"`. By the same rule `"500"` is $5. The Java and PHP SDKs call the field `maxListCost.amount`, and the C# and Go SDKs call it `MaxListCost.Amount`.

*Choosing the moment.* The team sets the budget in the request that creates the session. A session created without a budget cannot be given one afterward. Removal is also one-way: once a session's cap is removed, no new cap can be set on it.

*Reaching the cap.* At $1.25 the session and each of its threads pause. Requests already in progress can still complete and their tool calls still run, so the total can end up above $1.25.

*Scheduling the agent.* When the team later runs the agent from a deployment, a deployment budget of `"125"` applies that cap to each session the deployment starts. Ten sessions each get a separate $1.25 cap.

*What remains uncovered.* Below the cap, the budget places no restriction on the agent's actions. The team also runs a more trusted internal workload, so it puts the two in separate workspaces. Each workload authenticates through a Workload Identity Federation rule enabled in its own workspace only. Where federation is not possible, an API key scoped to that single workspace is the fallback. A credential that reached both workspaces would let the workload act in either one.